# Runner-level and repo-level installs of `stop-hook-nudge.sh`

`stop-hook-nudge.sh`, the Stop hook script that prompts Claude to commit and push in Claude Code self-hosted environments (public beta, Team and Enterprise), has two install locations. At runner level, save it as an executable in `~/.claude/hooks/` on the runner host and merge this block into `~/.claude/settings.json`; the runner seeds both into every session, and no repository changes:

```json
{
  "hooks": {
    "Stop": [
      {
        "hooks": [
          {
            "type": "command",
            "timeout": 10,
            "command": "\"$CLAUDE_CONFIG_DIR/hooks/stop-hook-nudge.sh\""
          }
        ]
      }
    ]
  }
}
```

At repo level, commit the script to `<repo>/.claude/hooks/` and change the command path in settings.json to `$CLAUDE_PROJECT_DIR/.claude/hooks/`.